Aspect-preserving downscaling is what a Claude model does by default with an image over its long-edge limit or its visual-token limit (a visual token is a 28×28-pixel patch). The image is reduced to the largest size that fits its resolution tier, which caps the token cost. Two cases end in an error instead. A developer can request rejection by setting the `transformations` field on the image block, and oversized screenshots and zoom images returned to the computer use and browser use toolsets are always rejected.